**Recording who sent an invitation**

Several scripts and colleagues at Oluwaseun's consultancy bring people into the Anthropic organization. He has been asking everyone to note their invitations in a shared document, which is rarely current.

In the Claude API, the `OrganizationInvite` object returned by `POST /v1/organizations/invites` has a `created_by` field that identifies the sender. Its `type` shows which kind of sender it was:

| Sender | `type` | Other field |
|---|---|---|
| User | `user_actor` | `user_id` |
| Service account | `service_account_actor` | `service_account_id` |
| Admin API key | `admin_api_key_actor` | `admin_api_key_id` |
| API key | `api_actor` | `api_key_id` |
| Anthropic staff | `anthropic_actor` | `email_address` |

For Anthropic staff, `email_address` is always null because staff aren't named. The whole `created_by` field is null if the sender isn't recorded. Oluwaseun's code checks for null first, then reads `type` to choose the ID field.